An "Approve all" button is on the wish list for a wedding-planning dashboard. The agent behind it sometimes has three tool calls paused at once, and the TypeScript developer intends to bundle the three answers into a single request to save round trips.

Claude Managed Agents on Amazon Bedrock (beta) calls for a different pattern: each confirmation goes in its own request. A confirmation is the client's response to a tool call that is waiting for approval, which happens under the `always_ask` permission policy and can happen under `auto`.

The button can stay in the interface. Its handler loops over the waiting calls and sends one request per confirmation, three requests in this case. Leaving a call unanswered does not make it expire, because the session waits with no time limit until the client responds or interrupts it.